**Is there something in the Claude plugin marketplace for putting maps and geocoding into an app on AWS?**

Yes. The Claude plugin marketplace on claude.com lists a plugin called Amazon Location Service. It guides developers through adding geospatial features to their applications with the service of the same name. Those features include maps, places search, geocoding (converting addresses to coordinates) and routing, among others. The plugin's guidance goes past the features themselves: it also covers authentication setup, SDK integration and best practices for working with Amazon Location Service.